**How does the DCF Inputs tab in the initiating-coverage model arrive at unlevered free cash flow?**

It starts from EBIT (earnings before interest and taxes) and the tax rate to get NOPAT (net operating profit after tax). Depreciation and amortization (D&A) is then added, while capital expenditures (CapEx) and the change in net working capital (NWC) are subtracted. The result is unlevered FCF. That is the bridge set out in Step 7 of Task 2 of the initiating-coverage skill, in the equity-research plugin of anthropics/financial-services. One year column of the template:

```
DCF INPUTS              2025E

EBIT                    XX
Tax Rate                X%
NOPAT                   XX

Add: D&A                XX
Less: CapEx             (XX)
Less: Chg in NWC        (XX)

UNLEVERED FCF           XX
```